After merging with a company that runs on Google Cloud, a language-flashcard startup is moving its storage off AWS. One leftover item is the Amazon S3 bucket that its Claude Platform workspace uses as customer-owned storage for Enterprise Frontier Safeguards (EFS), a beta feature. The developer assumes the usual routine applies: connect a new bucket, select it in each workspace, save.

That routine moves workspaces from one S3 bucket to another. Going to a Google Cloud Storage bucket is different, because Anthropic limits the number of buckets. The developer's next action is to talk to the startup's Anthropic account team about the move. Meanwhile the S3 bucket stays, along with Anthropic's access to it, since removing either early can lose new data.